Read and search access to a whole panel through a single login, with no write permission, is what the SMART scope `user/*.rs` grants. That is the default scope of mcp-server-fhir in the anthropics/healthcare repository. Some FHIR servers do not advertise `permission-v2`, and for those the scope syntax falls back from v2 to v1 through negotiation.